**Am I right that the Constant Contact app for Claude has tools for both physical addresses and email addresses?**

Yes. The Constant Contact listing in the Claude marketplace includes five address tools, and they split into those two groups. Three are named for a physical address:

```
getPhysicalAddress
putPhysicalAddress
addPhysicalAddress
```

The remaining two are named for email addresses:

```
retrieveEmailAddresses
addAccountEmailAddress
```

Each group has a tool whose name begins with "add." The physical address group uses the verbs get, put and add, while the email group uses retrieve and add. `retrieveEmailAddresses` is the only plural name of the five, and `addAccountEmailAddress` is the only one that mentions an account. Together they make up five of the 14 tools listed for the app.